**Why a background process ended together with a subagent in Claude Code**

Imagine a development server that was running in the background in Claude Code and stopped at the moment some delegated work wrapped up. Check who launched it. Background commands don't outlive the run of a foreground subagent that started them. Success, failure and interruption all have the same effect, so any end to that foreground subagent's run also ends the background command it began.